Vetting a Git marketplace is a step that a Claude Enterprise team can automate even though the marketplace gets connected by hand in claude.ai. The Plugins API checks marketplace content ahead of the connection through two endpoints, called with an Enterprise Admin API key:

```
POST /v1/organizations/plugin_marketplaces/validate_repository
POST /v1/organizations/plugin_marketplaces/validate_archive
```